Karim's platform team uses more than one kind of coding agent, and some of them find their instructions through a file at the repository level. He wants to know whether the Zoom plugin's material can serve those agents too, and under what license.

The Zoom plugin in `anthropics/knowledge-work-plugins` is packaged first as a Claude plugin. It also includes an `AGENTS.md` for agent ecosystems that use a repo-level discovery file. According to the plugin's README, the reusable core remains the `skills/` tree and its `SKILL.md` files, so that is the content Karim would be reusing, with `AGENTS.md` as the discovery file for agents that look for one.

On his second question, the Zoom plugin is under the MIT license.